Tide tables and harbor notices for a sailing-club app come from two websites that the developer knows by heart. The agent that writes the weekend briefing should read those pages and has no reason to go looking elsewhere.

In Claude Managed Agents, web access is controlled by listing both web tools explicitly in the `configs` of `agent_toolset_20260401` and setting `enabled: true` only on those the job needs. Reading known URLs calls for `web_fetch`; `web_search`, which finds pages, stays off.

```json
{
  "type": "agent_toolset_20260401",
  "configs": [
    { "name": "web_fetch", "enabled": true },
    { "name": "web_search", "enabled": false }
  ]
}
```

Since the sites are known in advance, the developer also adds them to `allowed_domains` on the `web_fetch` entry. If the environment's `networking` is `limited`, there is a second place to fill in: the same two sites go in the environment's `allowed_hosts` too.